Claude Opus 4.1 is retired, except on Claude Models on Google Cloud (Google managed) and Bedrock. It shares the most expensive rate in the Message Batches API price table, $7.50 / MTok input and $37.50 / MTok output (MTok is one million tokens), with Claude Opus 4. The exception for Opus 4 is narrower, covering only Claude Models on Google Cloud (Google managed). In that table, "retired" marks a model that may still be available on other cloud platforms.